The task list in Claude Code is Claude's own to-do checklist. It holds items that Claude created to plan multi-step work, and each item has an indicator showing whether it is pending, in progress, or complete. The list fills only in sessions that have the task-tracking tools. It should not be confused with the background-task view: running shells and subagents are shown by the `/tasks` command, not by the task list.